# Design Note: One Claude Support Assistant for Several Markets

**Goal.** A single assistant built on Claude Haiku 5.5 serves customers in Spanish, Brazilian Portuguese, Bengali, Swahili and Yoruba.

**Platform choice.** Language needs do not narrow the options, because multilingual support has stable status on all of these platforms: the Claude API, Amazon Bedrock, Amazon Bedrock (bedrock-runtime), Claude Platform on AWS, Microsoft Foundry, and Claude Models on Google Cloud in both its Anthropic managed and Google managed forms. It is always on in the Messages API. Claude accepts and produces text in most world languages that use standard Unicode characters, and it is particularly strong in zero-shot tasks across languages, where no examples are supplied.

**Expected variation.** Anthropic's Global-MMLU benchmark results state each language's score as a share of the model's English score. For Claude Haiku 5.5:

| Language | Share of English score |
| --- | --- |
| Spanish | 98.1% |
| Portuguese (Brazil) | 98.1% |
| Bengali | 95.4% |
| Swahili | 94.0% |
| Yoruba | 87.0% |

Spanish and Brazilian Portuguese are this model's highest non-English results, while Bengali, Swahili and Yoruba are its three lowest. Claude Sonnet 5.6 shows the same bottom three, at 98.0%, 97.7% and 95.0%, and peaks at 99.2% in Spanish. Those results were measured with adaptive thinking at the `max` effort level. The team will test all five languages on real support questions and give Yoruba the most attention.

**Localization.** Translation alone is often insufficient for effective communication, which also depends on cultural and regional awareness. Prompts for each market will take that context into account and follow general prompt engineering practice.